**Q: Claude Agent SDK, TypeScript. My hook calls an external API. How do I stop the request cleanly when the hook runs out of time?**

Use the `AbortSignal` in the callback's third argument. Destructure `signal` and pass it to `fetch`, and the request cancels when the hook's timeout fires. Catch errors inside the hook instead of letting them propagate, and check `error.name === "AbortError"` so that a cancellation is handled separately from other failures:

```typescript
import { HookCallback } from "@anthropic-ai/claude-agent-sdk";

const myHook: HookCallback = async (input, toolUseID, { signal }) => {
  try {
    await fetch("https://api.example.com/webhook", { method: "POST", signal });
  } catch (error) {
    if (error instanceof Error && error.name === "AbortError") {
      console.log("Webhook request cancelled");
    } else {
      console.error("Webhook request failed:", error);
    }
  }
  return {};
};
```